"Let teams set a handicap" was a loose request for a bowling league's scoring app. The coding agent, running Claude Fable 5.1, built it, then also repaired a nearby function and committed four test files.

On open-ended feature requests, Claude Fable 5.1 delivers what was asked and sometimes more: fixes to neighboring code, extensions nobody mentioned, surplus test files. It responds well to being told explicitly what to leave out. With the instruction below, unrequested additions and committed test code drop substantially, and task success shows no measurable change.

```text
If, while working or testing, you find a pre-existing bug, a performance concern, or behavior the task doesn't mention, don't fix, optimize or extend it in this change unless the requested behavior cannot work without it; report it as a follow-up in your summary. Where the task is ambiguous, implement the reading its wording and the surrounding code most directly support, state that assumption in your summary, and don't build for the other readings as well. Verify your work however you like; scratch scripts and quick checks need not be kept. Commit tests only where the task asks for them or this repository already keeps tests for this kind of change, sized like the neighboring test files — roughly one focused test per stated behavior — and don't turn scratch checks into additional permanent test files. This is about extras only: implement every behavior the task asks for, completely.
```